# Questions and answers: telemetry switches for Claude Code and Claude Desktop

These answers concern the Enterprise Admin Console, which has a **Telemetry & updates** page under **Desktop 3P** and a JSON editor on its **Claude Code** page.

**How do I keep Claude Code terminals from exporting to my OpenTelemetry collector?**
Add `"env": {"CLAUDE_CODE_ENABLE_TELEMETRY": "0"}` to the JSON on the **Claude Code** page. Expect a second effect: export to a collector named in the computer's managed settings, the Claude Code settings deployed to it, stops as well.

**Do Claude Desktop's Code sessions follow that variable?**
They do under specific conditions. Claude Desktop must be 20.24353.0 or later, `otlpEndpoint` must be unset, and the session must be outside SSH and WSL. Such a session follows `CLAUDE_CODE_ENABLE_TELEMETRY` and the `OTEL_LOG_` variables set to `0`, unless the computer's managed settings set the same variable.

**Does the JSON affect tasks and chats in the Claude tab?**
Mostly it doesn't. They follow the Desktop 3P fields and, from Claude Desktop 20.24353.0, some `env` variables that reduce telemetry to Anthropic.

**Why are new tasks and chats missing from my Claude Code metrics in Claude Console?**
If you use the Claude API and the JSON sets `DISABLE_TELEMETRY` to `1`, those metrics leave them out in Claude Desktop 20.24353.0 or later.

**What stops product analytics?**
Turn on **Block nonessential telemetry** on the **Telemetry & updates** page.

**Does that switch change anything else for developers?**
Yes. While it is on, Claude Code turns off its automatic updates for developers who are signed in to the organization.